**Matching a working directory to its session folder**

An agent that ran in `/Users/me/proj` has its Claude Code or Claude Agent SDK sessions in a folder called `-Users-me-proj` under `projects/`. The rule is to take the absolute path and swap each character that is not a letter or digit for `-`. Very long paths need care: when the converted name exceeds 200 characters, Claude Code cuts it and adds a hash, so compare only its first 200 characters when listing `projects/`. The result fills the `<encoded-cwd>` slot in `~/.claude/projects/<encoded-cwd>/*.jsonl`.